Priya, a former property attorney, reviews leases in a particular order that she has refined over years, and she is tired of explaining the steps from the beginning each time. Anthropic's Founder's Playbook for AI-native startups points to Skills, which codify a founder's recurring workflows into reusable routines that Claude runs the same way every time. Its two examples are "how I audit a commercial lease" and "how I triage a patient intake form." Skills build on the knowledge a founder has already shared with Claude through extended conversations, projects and memory. The playbook claims that over months this captured domain knowledge becomes a proprietary knowledge substrate that no generalist AI can match. Priya's lease review is a recurring workflow of the kind she could codify as a skill.